**Q: I've been coding for years and I'm wary of agents touching my repo unannounced. I heard JetBrains' Junie shows a plan before it edits anything. Is that so?**

Yes. Anthropic's customer case study on JetBrains describes a four-step workflow for the Junie coding agent that balances the agent's autonomy with developer control, and plan review is the third step:

1. **Task assignment:** developers delegate coding tasks, from simple changes to complex features.
2. **Project exploration:** Junie analyzes the codebase to understand the project context.
3. **Solution proposal:** Junie presents a plan for developer review before making changes.
4. **Task execution and testing:** Junie implements and tests the code, and adjusts it if needed.